**I assumed the `` !`command` `` lines in a Claude Code skill always run in bash. What decides the shell?**

Bash isn't guaranteed. For these injected commands, which run before Claude sees the skill, Claude Code picks a tool from the `shell` key in the skill's frontmatter and from your environment:

- `shell: powershell` with the PowerShell tool enabled: the commands run through the PowerShell tool.
- `shell: bash` when bash isn't available, as on Windows without Git Bash: the invocation fails before any command runs.
- Any other combination: the Bash tool when bash is available, and the PowerShell tool when it isn't.

So a skill with no `shell` key uses the Bash tool where bash exists and the PowerShell tool otherwise.